Outbound traffic from an elevator-maintenance company's servers passes through a proxy with a list of permitted hosts. A developer adding Claude to summarize fault logs must supply the entries before anyone has chosen an endpoint type.

The choice among global, multi-region and regional endpoints exists on Claude Models on Google Cloud (Google managed), the offering that Google operates as part of its Agent Platform. Its requests go to one of these hosts:

```
aiplatform.googleapis.com
aiplatform.us.rep.googleapis.com
aiplatform.eu.rep.googleapis.com
{region}-aiplatform.googleapis.com
```

The last line is a pattern, with `{region}` standing in for the region name.

Claude Models on Google Cloud (Anthropic managed) differs: its location is `global`, and its requests go to `claude.googleapis.com`. If the team wants a multi-region or regional endpoint, the Google managed offering is the one that has them; otherwise either offering has a global location.